**Q: I'm designing a table for Compliance API activities and planned to make the organization column NOT NULL. Which fields do the records share, and is that constraint safe?**

It is not safe. Records from `GET /v1/compliance/activities`, such as `abuse_decision_received` and `account_deleted`, carry `type`, `actor`, `id` (for example `activity_abcd1234`), a date-time `created_at`, `organization_id` and `organization_uuid`. Both organization fields are optional and nullable. `organization_uuid` is null when the activity is not tied to an organization, for example login and logout events or calls to the Compliance API.

Some sign-in and sign-out activities are also copied to each organization they apply to. A key restricted to one organization returns those copies, and their organization fields name the organization that received the copy.